Imagine a company that opens a second office and wants its staff and servers there to reach its Claude organization. The new network's public addresses have to go on the one list of IP ranges that governs the whole organization, since Anthropic turns away any covered request whose public IP address falls outside those ranges. An admin or owner of the organization sets the list up in settings, and the company's own tooling can update it through the Admin API. This list is the IP allowlist, which is in beta.